**Fitting up to 25 Zoom Video SDK participants into a grid**

To tile participants evenly, take `Math.ceil(Math.sqrt(count))` columns and `Math.ceil(count / cols)` rows, then divide the container's `clientWidth` by the columns and its `clientHeight` by the rows. The count is capped at `maxPerPage`, which defaults to 25, and each tile is drawn at quality 2:

```javascript
const x = (index % cols) * cellWidth;
const y = Math.floor(index / cols) * cellHeight;

stream.renderVideo(
  this.getCanvas(userId),
  userId,
  cellWidth, cellHeight,
  x, y, 2
);
```

Adding or removing a participant redoes the layout. The custom video guide in the partner-built Zoom plugin for Claude packages this logic as a class called `GalleryView`.